**MCP and skills compared**

MCP and skills play different roles in Anthropic's "Complete Guide to Building Skills for Claude". MCP stands for connectivity in the comparison: it connects Claude to a service such as Notion, Asana or Linear, provides real-time data access and tool invocation, and sets "What Claude can do". Skills stand for knowledge: they teach Claude how to use the service effectively, capture workflows and best practices, and set "How Claude should do it".